**Running version 1 `FastMCP` code in a new Python project**

Python code that imports `FastMCP` from `mcp.server.fastmcp` runs on version 1 of the MCP Python SDK and breaks on version 2, where `FastMCP` was renamed. To keep such an MCP server working, constrain the SDK to a version lower than 2 at install time. The constraint is written `"mcp[cli]<2"`, and both uv and pip accept it:

```bash
# uv
uv add "mcp[cli]<2"

# pip
pip install "mcp[cli]<2"
```